System prompt guidance is the next step for adaptive thinking on Claude Platform when the chosen effort level still yields too little or too much reasoning. The line applies to every turn. For more thinking:

```text
This task involves multistep reasoning. Think carefully before responding.
```

For less thinking:

```text
Thinking adds latency and should only be used when it will meaningfully improve answer quality, typically for problems that require multistep reasoning. When in doubt, respond directly.
```